**Q: Our plant has never set up any scheduled reports. Does that mean we can't get started with Claude for Manufacturing?**

No. The onboarding skill in Anthropic's Claude for Manufacturing plugin tells Claude to treat missing exports as common and not a dead end. The plugin's data foundation is a folder where scheduled export files land, so when those files don't exist yet, Claude is instructed to write an export request specification for your IT team. The bar is that IT can implement it without a follow-up call. It spells out the exact fields with their types and units, the file format and encoding, the naming convention, the landing path, the cadence, the window of time each file covers, and what to do about late or corrected records.